"Advancing Claude for Financial Services" is a webinar hosted on claude.com and available on demand. Its subject is the way leading financial services institutions are transforming their operations with Claude, Anthropic's AI. Viewers also hear directly from leaders in the financial services industry, who describe how they are driving AI transformation at scale.